**When am I not allowed to touch effort on a Claude refusal retry?**

*Experienced with fallback credit. I know effort has some slack, and I want its limits.*

In the fallback credit beta, a retry that redeems a refusal's token can change, add or remove the top-level `output_config.effort` on three platforms: the Claude API, Claude Platform on AWS and Microsoft Foundry. It's an exception to the rule that `output_config` must match the refused request.

Two situations cancel it, even on those platforms:

1. The token came from a message thread.
2. The retry also has to leave out `thinking` or `output_config.task_budget`.

The allowance names the top-level field and those three platforms only, so don't build on it for Amazon Bedrock or Claude Models on Google Cloud.